Bedrock's version of Claude Managed Agents memory stores (beta collections of text documents kept across sessions) doesn't place a directory in the session's sandbox. The agent gets to a store by way of memory tools that the service runs. Requests to memory store endpoints on Amazon Bedrock carry the `managed-agents-2026-04-01` beta header and nothing memory-specific, so `agent-memory-2026-07-22` is not to be sent there. For the setup steps, follow AWS's documentation.